# Decision Guide: How Far to Restrict Live Artifacts in Claude Desktop on 3P

Live artifacts are interactive pages that Claude saves on users' computers in Claude Desktop on 3P (third-party mode). Four boolean managed-configuration keys limit them, and the right one depends on what you want to stop.

| Goal | Key to turn off | Since version |
| - | - | - |
| Stop live artifacts altogether | `liveArtifactsEnabled` | 18.57950.0 |
| Stop pages from asking Claude | `artifactsClaudeEnabled` | 19.9903.0 |
| Stop pages from calling users' connectors | `artifactsConnectorsEnabled` | 19.9903.0 |
| Stop requests for camera or microphone access | `artifactsDeviceAccessEnabled` | 20.3155.0 |

**Choose the full stop when no page should run.** `liveArtifactsEnabled` reaches pages made in chats, tasks, and Code sessions. Once it is off, Claude cannot make or change one. Existing pages are not deleted, but they no longer open, so they cannot use connectors or ask Claude, and users get only a saved preview, if any. Viewing that preview is not use, so `chatSessionRetentionDays` can still delete the ones made in chats.

**Choose a narrower key when pages should keep opening.** With `artifactsClaudeEnabled` off, an artifact opens and its requests to Claude fail. On a device, that applies to every live artifact and to every other artifact whose page asks Claude itself. With `artifactsConnectorsEnabled` off, the artifact opens and its connector calls fail, which on a device applies to every live artifact.

**Weigh device access separately.** `artifactsDeviceAccessEnabled` lets an artifact ask each person for the camera or microphone, and in a browser for motion access too. On a device it covers live artifacts. Whatever an artifact captures can be saved, sent to Claude, or sent to other people who have it open.